**The agent-initiated header on personal account email**

An agent-initiated header is added to emails that Claude sends, forwards or drafts through the Microsoft 365 connector with a personal Microsoft account, which can be connected on Free, Pro, Max and Ultra plans. The header identifies the email as agent-initiated. Two things go untagged: drafts that Claude didn't create, and calendar invitations.